**Retaining keep-tail or background compaction on purpose**

Keep-tail compaction (verbatim recent turns after a summary) and background compaction (a summary swapped in later) can stay in a Claude API app even though their retained thinking fails the preserved-thinking check. There are two ways: strip thinking from the retained turns deterministically and record the strip, or send `drop_block`, which has the API remove those blocks. Both lose the same reasoning; the strip is explicit and `drop_block` is one field. Measure what the kept scheme costs, record the decision, and do not assume a rewrite is required.